**What carries software from idea to production**

An idea becomes production software by being planned, designed, built, tested, deployed and then maintained. Most organizations follow some variant of those six stages. The name for this overall process is the software development lifecycle, or SDLC, and it is the process that Claude Academy's AI-native SDLC playbook compares, stage by stage, in its traditional form and its AI-native form supported by Claude.